**Reference sheet: values that a Linked billing integration needs**

Linked billing lets a developer's back end bill a customer's Claude organization. The back end calls the Claude API as its own operator service account and names the customer's user profile, a record in the developer's organization whose ID tells Anthropic who pays. This sheet lists the values involved.

| Used by | Value | Location |
| --- | --- | --- |
| SDK and CLI code | Operator service account's federation settings | Environment variables, with the federation JWT's file in `ANTHROPIC_IDENTITY_TOKEN_FILE` |
| cURL calls to the Claude API | Service account's access token | `ANTHROPIC_AUTH_TOKEN` |
| Calls to `auth.claude.com` | Client assertion JWT | File named by `CLIENT_ASSERTION_FILE` |
| The whole flow | Client ID and redirect URI | The OAuth app's page in the Claude Console |

Two of these values are JWTs. Their audiences usually differ, so the client assertion and the federation JWT belong in separate files. The assertion rotates, which is why its file is read afresh on each request.

The model on a billed request is one more value to check. Linked billing supports `claude-haiku-4-5-20251001`, `claude-haiku-5-5`, `claude-sonnet-4-6`, `claude-sonnet-5`, `claude-sonnet-5-5`, `claude-sonnet-5-6`, `claude-opus-4-5-20251101`, `claude-opus-4-6`, `claude-opus-4-7`, `claude-opus-4-8`, `claude-opus-5`, `claude-opus-5-5`, `claude-opus-5-6`, `claude-mythos-preview`, `claude-mythos-5`, `claude-mythos-5-1`, `claude-mythos-5-2`, `claude-fable-5`, `claude-fable-5-1` and `claude-fable-5-2`.

These details describe prerelease software. Claude Platform OAuth is a Beta Service under the developer's agreement with Anthropic (for example, the Commercial Terms of Service) and the Service Specific Terms. It might not suit production use, and its endpoints, parameters and behavior can change while the beta lasts.